A literature-review tool runs long batches of questions through Claude Opus 5.6. When one is declined, the developer's script marks it as failed and leaves a gap in the report. She wants a second attempt on a different model.

Claude Platform supports this as fallback: retrying a refused request, one that returned `stop_reason: "refusal"`, on another model. Three models are permitted as fallbacks for Claude Opus 5.6:

* `claude-opus-5-5`
* `claude-opus-5`
* `claude-opus-4-8`

She picks one of two approaches. Server-side fallback is in beta, works on supported platforms, and is requested with the `server-side-fallback-2026-07-01` beta header and the `fallbacks` parameter. Client-side fallback happens in her application, through the SDK middleware or her own retry code. The reasoning of Claude Opus 5.6 doesn't carry over to the fallback model.